Rally's MCP server, available as the rally-mcp plugin in the Claude marketplace, supports four kinds of activity. A user can search their participant pool using natural language, manage studies and interview sessions, access recorded transcripts and survey responses, and draft new studies through conversation. These capabilities come from connecting Rally to an agentic recruitment workflow.